**Who changes the assistant, and who runs it**

Two groups at a freight-quoting startup keep editing the same Python module. One group adjusts how the quoting assistant is configured, and the other writes the service that launches it for customers. They want a clear boundary.

Claude Managed Agents work divides along that line. The control plane covers creating and updating agents and environments. The data plane covers running sessions with a stored agent ID.

In the recommended arrangement, the `ant` CLI owns the control plane: agents and environments are defined as version-controlled files and synced with `ant apply`. Application code owns the data plane, calling `client.beta.sessions.create` with the saved ID. This works because agents are persistent, so the service only needs to reference one. Creating agents in Python remains available for cases that require programmatic provisioning, with the create call placed in setup.